**Q: Can a Claude Code hook copy text to the clipboard with OSC 52 through `terminalSequence`?**

No. `terminalSequence`, the hook JSON field for escape sequences that Claude Code emits on your behalf, takes a string of one or more allowlisted sequences, terminated with BEL or ST:

- OSC `0`, `1`, `2`: window and icon titles
- OSC `9`: iTerm2, ConEmu, Windows Terminal, and WezTerm notifications, including `9;4` taskbar progress
- OSC `99`: Kitty notifications
- OSC `777`: urxvt, Ghostty, and Warp notifications
- Bare BEL

Everything else is rejected, including OSC 52 clipboard writes, CSI cursor and color sequences, OSC palette sequences, OSC 8 hyperlinks, and OSC 1337. If the value contains anything outside the allowlist, Claude Code ignores the field.